The technical lead of a furniture retailer, an Owner in its Claude Enterprise organization, has finished a service that approves or rejects staff prompts. On the settings page in claude.ai, the switch that should start enforcement stays off, and a warning says prompts aren't being inspected yet.

Inference hooks need a saved address for the AI security server, the service that returns allow or deny verdicts. Until one exists, **Enforce verdicts** remains off and carries a **Requires endpoint** badge. To supply it, she works from the page whose breadcrumb reads **Data and privacy / Inference hooks**:

1. Click **Configure** to open the **Set up endpoint** dialog box.
2. Fill in **Endpoint URL** with the address that receives verdict requests. Only `https://` URLs are accepted.
3. Click **Next** to save.

Afterward the button's label changes to **Edit**.